Copying a working integration from one subsidiary to another produced a surprise at a holding company. The first subsidiary's export includes browser and spreadsheet conversations from staff machines; the second shows far fewer products, and older content is gone. The second is a Claude Enterprise organization with HIPAA readiness enabled.

That setting changes what the Compliance API local session endpoints at `/v1/compliance/apps/sessions/local` return. With HIPAA readiness enabled, they return Cowork and Claude Code sessions only, labeled `cowork` and `claude_code` in the `product_surface` field. Local sessions from other products, such as Claude in Chrome, Claude Science, and Claude for Microsoft 365, are omitted.

Captured session content in such an organization is stored for 30 days. The developer should run the second subsidiary's export well within that window and drop the other local products from its expected list.